Ines manages software for a festival that must schedule hundreds of Zoom panels in one import. She wants a brief burst allowed at the start and a steady pace afterward.

A token bucket provides that: each request spends one token, and tokens refill over time. These tokens are counters, unrelated to access tokens. The Zoom plugin's distributed meeting fallback reference (`anthropics/knowledge-work-plugins`) defines `TokenBucket(capacity, refillPerSec)`, which starts full with `capacity` tokens.

```ts
async take() {
  while (true) {
    const now = Date.now();
    const elapsedSec = (now - this.lastRefill) / 1000;
    this.tokens = Math.min(this.capacity, this.tokens + elapsedSec * this.refillPerSec);
    this.lastRefill = now;
    if (this.tokens >= 1) {
      this.tokens -= 1;
      return;
    }
    await sleep(100);
  }
}
```

Each pass adds elapsed seconds times `refillPerSec`, never going above `capacity`. If at least one token is available, `take()` consumes it and returns. If not, it checks again every 100 ms. The reference's create worker awaits `deps.limiter.take()` before creating each meeting.